**Getting in-house model names into the Office add-ins**

A gateway administrator at a logistics firm has given the Claude models his own names on the company's LLM gateway. For developers on Claude Code he set those names through environment variables, and he is now hunting for the matching setting in Claude for PowerPoint.

Environment variables are the Claude Code method. The Claude Office add-ins (Excel, PowerPoint, Word, Outlook) take custom model names from the gateway's own model list when the add-in manifest uses this format, which is the default:

```
gateway_api_format: anthropic
```

In this format the add-in calls `GET /v1/models` at sign-in and each time the pane loads, so his job is to have the gateway list the models. Outlook offers only those listed models that it supports. With the `bedrock` and `vertex` formats, the add-in uses a built-in model list instead of calling `GET /v1/models`.